`anthropic_beta_claude_tag_bundle_targets` is a data source in the Anthropic Terraform provider, which is installed from the address `anthropics/anthropic` and is in public beta. Given one Bundle, it returns that Bundle's Bundle Targets. A Bundle Target is a record of one place where the Bundle is attached, and that place is either a Slack channel or a Slack workspace. Because the provider is beta pre-release software, breaking changes may require updates to a configuration that uses it.

```hcl
data "anthropic_beta_claude_tag_bundle_targets" "example" {
  bundle_id = "capp_..."
}
```